**My 9am review task in Claude Code Desktop ran at 11pm, which made no sense for what it does. How do I keep late runs from doing the wrong thing?**

You saw a catch-up run. When the app starts or the computer wakes, Desktop starts one run for a local scheduled task's most recently missed time, looking back seven days. If your machine slept all day, a 9am task can end up running at 11pm.

When timing matters, put guardrails into the task's prompt, for example:

```
Only review today's commits. If it's after 5pm, skip the review and post a summary of what was missed.
```

The late run still starts, but its instructions tell Claude what to do at that hour.